A hotel group runs a guest-messaging assistant on Claude, with one child organization per brand. Its platform engineer wants to check that no brand's recorded access events were later removed or altered, and she has started asking each brand's admin for a separate API key.

She can stop collecting keys. The record she wants to check is the Access Transparency transparency log, an append-only, signed log of Access Transparency events. It is in beta, belongs to Access Transparency (available to eligible customers), and is read through the Compliance API. A single parent-organization key reads the log of any enrolled child organization when the request passes the `organization_id` parameter. One key therefore covers every enrolled brand.

If she uses a generic C2SP tlog-tiles client that supports ECDSA note keys, a thin wrapper must send the `x-api-key` and `anthropic-version` headers, plus `organization_id` for the parent key. Each brand still needs its own verification run.